Aurora DSQL is characterized as serverless, distributed SQL in the Claude marketplace listing for the Databases on AWS plugin. The wording comes from the entry for dsql, the plugin's component for building with Aurora DSQL, which says users can "develop applications with a serverless, distributed SQL" offering. Both adjectives, serverless and distributed, are the listing's own terms for Aurora DSQL.